Halfway through a data-cleaning job, a freelance analyst called Renzo decides that he would rather have his Claude Code session in Anthropic's desktop application. He signs in to Claude Code with an API key and wonders whether he can bring the session along. He can. Since the week of December 14–18, 2026, people who sign in to Claude Code with an API key or a Console account can copy their session to Claude Desktop by typing one command:

```
/desktop
```

The command asks before it copies anything, so Renzo gets to confirm first, and nothing is copied just because he typed it. A colleague of his who signs in with a Console account can use the same command.